**Q: I'm starting a brand-new MCP server in TypeScript. Anthropic's skills repo has a file called node_mcp_server.md, so that's the one to follow, right?**

Not for a new server. The file `skills/mcp-builder/reference/node_mcp_server.md` in the anthropics/skills GitHub repository is the Node/TypeScript MCP Server Implementation Guide, and it covers v1 of the TypeScript SDK, the package `@modelcontextprotocol/sdk`. Its opening note says to use it only for projects that already depend on v1, and it sends anyone building a new server to the v2 guide instead. If you were maintaining an existing codebase that already depends on v1 of the SDK, this file would be the right reference. Since you are starting fresh, the v2 guide is the one that applies.